**Token exchanges in Claude Tag federated agent access**

A token exchange, in which Claude Tag trades its identity token for a credential, shows a different pattern from calls to a gateway. Google Cloud sees a token once per exchange, and so does an authorization server. A gateway, by contrast, receives the same federated agent access token, with the same `jti` (token ID), on many requests from a session.